Preview handling for event deltas, the beta live-text feature of Claude Managed Agents, is optional for any client. The `event_start` and `event_delta` events exist to help render text early, on a best-effort basis. Skipping them costs only the live display: the buffered events, including each `agent.message` emitted after its model request completes, still form a complete and correct session event stream.